**Briefing: what a merchant can manage through Pine Labs One in Claude**

*What actions are available?* The Pine Labs One connector for Claude gives a merchant more than data to read. Its marketplace listing says that merchants can raise support tickets and can manage PineAI agents, chat sessions and scheduled business reports. PineAI is the name the listing uses for these agents and the related workflows.

*Which tools relate to agents?* Three listed tools carry the word in their names: `createAutonomousAgent`, `enableAgent` and `getAgents`.

*Which relate to chat sessions?* The matching pair is `createChatSession` and `getSessionMessages`.

*Which relate to schedules and runs?* A merchant working with scheduled business reports will find `createSchedule` and `deleteSchedule` on the list, alongside `getScheduleCount` and `getScheduleRuns`. A further tool, `getRunHistory`, belongs to the same family of agent, session and schedule tools.

*How is access controlled?* OAuth, an authorization standard, secures access to the connector. Whatever results come back are scoped to the merchant account that is signed in, so the agents, sessions and schedules that a merchant sees are those within that account's scope.

*Who should read this?* Anyone deciding whether to add the connector should plan for both sides of it. The management features cover tickets, PineAI agents, chat sessions and scheduled reports, and all of them are reached through the OAuth-secured access of a signed-in Pine Labs merchant.